**SpecSheriff: what the plugin is and what it contains**

SpecSheriff is a plugin in the Claude marketplace for spec-anchored development. Its listing describes it as "the skills, the SpecSheriff guidelines and the SpecSheriff tools that hold a specification, its tests and its code to one another." Three artifacts are therefore in play, namely the specification, the tests and the code, and the plugin supplies skills, guidelines and tools to keep them bound together.

The package has three kinds of content. The first is a single component named Specsheriff, which runs on the user's computer. The second is a set of seven skills: `spec`, `spec-adopt`, `spec-doctor`, `spec-init`, `spec-remove`, `spec-review` and `spec-settings`. The third is a set of three hooks, `PostToolUse`, `PreToolUse` and `SessionStart`.

Each hook is tied to its own moment. `SessionStart` runs when a session starts. `PreToolUse` runs before a tool call, and `PostToolUse` runs after one, so the two sit on either side of a tool call.

Among the skills, `spec` is the one that carries the guidelines. These say how the project's specification is kept and how it is implemented. The specification is worked on in nodes, and the plugin's listing says to load `spec` before writing or changing a node of the specification. That is one of several cases that the listing gives for loading the skill, not the only one.